**Score and transcript don't match after a restart**

*Weird one. I restarted my Claude eval after it died, and now one case has two rows for the same repetition, and the grade I'm seeing doesn't fit the transcript. What did I do wrong?*

Most likely your resume logic isn't idempotent at the right key. The key should be the pair **(case, rep)**, where rep is the repetition number of that case. On restart, the runner reads what is already written and skips exactly those pairs, no more and no fewer.

Done that way, resuming never produces a duplicate row for a rep, so you can't end up with a score from one model call sitting beside a transcript from another.